**One more vendor invoice is one too many**

The finance lead at a regional bakery chain has a rule for new software: it gets paid through the Google Cloud account that the company already has, or it doesn't get bought. A developer there wants Claude to turn each store's handwritten waste logs into a weekly ordering suggestion, and she assumes that the rule shuts her out.

Claude Models on Google Cloud (Anthropic managed) fits her case. It is the Claude API itself, operated by Anthropic, and her code reaches it through the bakery's Google Cloud project. Google Cloud takes care of both access and billing, which satisfies the finance lead's rule.

She should name the offering in full when she files her request. Google Cloud has two offerings for Claude, and this is the one marked "Anthropic managed."